After a reorganization, an office administrator's monthly per-person report still lists people who were deactivated or who moved to another organization. He has been deleting those lines by hand.

The Claude for Government Analytics API (beta) can drop them for him. Setting `exclude_deleted_users` to `true` leaves out the usage of members who are now deactivated or in another organization. The parameter requires `group_by[]=actor`, which splits the rows by member:

```
starting_at=2026-10-01T00:00:00Z&ending_at=2026-11-01T00:00:00Z&group_by[]=actor&exclude_deleted_users=true
```

The parameter has a side effect: totals drop, because those members' usage is no longer counted. It suits a list of current staff. When he needs everything the organization used in October, including usage by people who have since gone, he leaves the parameter out.